`BetaManagedAgentsDeltaType` is a string type in the beta Sessions API for Claude Managed Agents on the Claude platform. It is defined as a choice between two literal values: `"agent.message"` and `"agent.thinking"`. Any value of this type is one of those two strings, each written with the `agent.` prefix.

```
BetaManagedAgentsDeltaType = "agent.message" or "agent.thinking"
```